Picture the owner of a neighborhood print shop reading a drafted reminder to a customer who is repeatedly late. The pressure is exactly right, but the phrasing is nothing she would ever say. She asks herself whether a draft like that counts as a success.

By the standard of the invoice-chase skill in Anthropic's Small Business plugin, it does not. The skill states: "A correctly firm reminder that doesn't sound like the owner still gets rewritten by hand, which is the outcome the skill exists to prevent." Firmness, which `tone-matching.md` sets from payment history, is only one of two things that shape a reminder. The other is the plugin's shared voice profile, which decides how the message sounds. The skill therefore tells Claude to read the voice profile before drafting, as the reminder will carry the print shop owner's name.